By the time a cluster administrator looks at the pod serving his team's Claude Code cloud sessions, it has already restarted. He needs to see what the previous attempt printed before it quit.

For runners of a Claude Code self-hosted environment (public beta on Team and Enterprise plans) that run in the `claude-runner` Deployment in the `claude-runners` namespace, this command reads the last run's output:

```bash
kubectl logs --previous -n claude-runners deploy/claude-runner
```

If that run was a failed start, meaning the runner couldn't start with its configuration or host, the line explaining why is among the last lines of the output. It either contains `[runner:fatal]` or begins with `error:`.

The command covers only one pod of the Deployment. To read another pod's last run, he names that pod in place of `deploy/claude-runner`.